**When the receiving organization is why a migration failed**

Plan, seats and organization status can each stop a personal Claude account from migrating into an organization, and the Claude Compliance API has a reason code for each. A member lacking a usable seat produces `target_membership_not_provisioned` or `target_membership_unassigned_no_seats`. An organization that turned inactive while the migration was still unfinished produces `target_became_inactive`. A plan that does not take the migration produces `target_not_enterprise_org`. Look for these codes in `failure_reasons` on the `account_migration_failed` activity returned by `GET /v1/compliance/activities`.